A GitHub pull request where nothing happened and a pull request with an explanatory comment call for different troubleshooting in Claude Code's PR Steward. If a comment is there, its wording identifies the problem, so look it up first. If the pull request is silent, go through each reason for not starting in turn, such as draft status, a fork, a disable marker in the description, or a setting that is off, because several of these causes leave no trace from PR Steward.